A reader who expects deep implementation detail in the Model Context Protocol's extension framework will find an emphasis on governance instead. That was deliberate: the aim was a relatively simple, structured way for people to begin building and proposing optional protocol additions, with clear governance first and adjustments to follow as experience accumulated. These three ideas are named start simple, clear governance and refine later, and they are the stated principles of SEP-2133 (Extensions), the Standards Track proposal created 2025-01-21 that reached Final status. Protocol changes made after finalization are not reflected in that proposal.